**Q: I join cloud sessions to projects on `claude_project_id`. Does a null there always mean the session was never in a project?**

It doesn't. In the Compliance API remote session list (`GET /v1/compliance/apps/sessions/remote`, Claude Enterprise only), `claude_project_id` is `null` when the session is not in a project. It can also be `null` for a session that remains after its project in the new projects experience has been deleted.

When the value is present, it is the ID of the claude.ai project that the session belongs to. Your join should accept two prefixes: `claude_proj_`, as in `claude_proj_01KGp4eZNug9ri4kE35RSppq`, and `chan_` for projects in the new projects experience.